When the Claude API automatically disables a telemetry destination, for `sustained_failure`, `invalid_address` or `redirect`, the disable is always reversible. Disabling such a destination again does not overwrite its reason, so one disabled for `redirect` still shows `redirect` afterwards. To turn it back on, a caller sets `state` to `enabled` through the beta update call, `POST /v1/organizations/telemetry_destinations/{destination_id}`.